Transaction history reaching back as far as 24 months is available to Claude for shared accounts, each entry carrying its date, amount, merchant, category, and the description supplied by the bank. Claude also reads balances, credit limits, bank names, and each account's name, type, and last four digits. Account numbers arrive shortened from Plaid, the bank-connection network, normally to four digits, with one exception: a bank that puts the whole number in an account name or transaction description may expose it there. This access comes from Personal Finance, in beta for US users on Pro, Max, and Ultra plans.